**Give me the who-gets-what breakdown of the Claude CMEK key policy in AWS KMS. Actions and principals only, please.**

The policy for customer-managed encryption keys (CMEK) has two principals:

| Principal | Actions |
|---|---|
| `arn:aws:iam::<AWS_ACCOUNT_ID>:root` (your account) | `kms:*` |
| `arn:aws:iam::915198916910:role/anthropic-cmek-client-us` (Anthropic) | `kms:Encrypt`, `kms:Decrypt`, `kms:DescribeKey` |

Anthropic's IAM role receives exactly those three actions and nothing more, while full administration stays with your AWS account. The encrypt and decrypt grant is also conditioned on `kms:EncryptionContext:anthropic:org_uuid` matching your organization ID.

Put only the role ARN that Anthropic publishes in its documentation into the policy. Never use one that reached you by email or chat.